Exactly ten digits, and exactly five uppercase letters or digits: these are the two value shapes tested when claims loaded into the anthropics/healthcare fraud-detection skill are validated. The ten-digit rule applies to the `billing_npi` column and is written `billing_npi ~ '^\d{10}$'`. The five-character rule applies to the `hcpcs` column and is written `hcpcs ~ '^[A-Z0-9]{5}$'`. Together they make up the format checks listed in step 5 of the skill's LOAD-CLAIMS.md guide.